When Claude makes a tool call, when a user submits a prompt, or when part of the interface gets drawn, Claude Code can hand that event to a JavaScript or TypeScript function. The function may simply observe what happened, alter it, or take over the event. A plugin built from event handlers of this kind, altering the appearance and behavior of Claude Code, is called a mod.